Blocking Claude Mobile apps and mobile browsers for selected people, not the whole organization, is possible on Enterprise plans only. Those people go into a group, the group is assigned a custom role, and each person's role is set to Custom on the Members page, which leaves them only the access their custom roles give. Before saving, switch off whatever they shouldn't have: new roles begin with every capability, connector, and model the organization allows, and access across custom roles is additive. The Mobile app restriction option itself is chosen on the role's Restrictions tab in Organization settings > Roles.